**Announcing a changed set of actions from hand-written definitions**

Devraj writes JSON Schema by hand for a recipe planner that renders in Claude as an MCP App. The actions he offers Claude depend on the screen: a scaling action should exist only after a recipe is selected. He needs a way to signal that the set is different now.

His actions are app tools, defined in the view (the rendered UI) through the `onlisttools` handler of the MCP Apps SDK for TypeScript. Whenever the list returned by that handler changes, the view calls `app.sendToolListChanged()`:

```ts
const app = new App(
  { name: "Recipe planner", version: "1.0.0" },
  { tools: { listChanged: true } }
);

// after the list that onlisttools returns has changed:
app.sendToolListChanged();
```

The method requires `@modelcontextprotocol/ext-apps` 1.7.0 or later, so Devraj checks his installed version first. App tools themselves aren't available in every organization or conversation.